"Fast mode has been disabled by your organization" can be a false report in Claude Code when a proxy sits in the path of the fast mode availability check, the request sent to `api.anthropic.com` before fast mode is offered on the Anthropic API. If the proxy intercepts that request and answers with its own page, Claude Code reads the page as a response saying the organization has fast mode disabled. A TLS-inspecting proxy that returns an HTTP 200 block page is one example.